**Why the first content block may not be the tool call**

Code that assumes the first item of a response's content is the answer or the tool request can pick up the wrong block. Checking each block's `type` avoids the problem, for example in the Anthropic Python SDK:

```python
tool_calls = [b for b in response.content if b.type == "tool_use"]
```

The cause is a block of type `'thinking'` that can come before the text or `tool_use` block. It appeared in the Claude Cookbook's "Tool choice" sentiment runs that used `tool_choice={"type": "auto"}`, and the model that may return it is Claude Haiku 5.5, `claude-haiku-5-5`.